Which clients received business sale proceeds this quarter with no review since? Which ones mentioned a friend going through a liquidity event? Answering such questions for every client across a financial advisory firm, and giving each office a list it can act on, is one route to organic growth from the firm's existing book of clients. Both questions are the examples that Zocks, an AI assistant for advisors, gives of this use in its Claude Marketplace listing.